A code review at a vineyard-inventory company turns up a regular expression. It searches the text of each failed agent response for a phrase that the author once saw when an edit clashed with someone else's. The check passes today, but it depends on wording that carries no guarantee.

Claude Managed Agents (beta) signals a conflict, meaning a request that clashes with the resource's current state, through HTTP status 409. The `message` string inside the error body can be reworded, so code should never use it to detect the conflict. In JavaScript, where `response` is the HTTP response of the failed call, the test is on the status alone:

```javascript
const isConflict = response.status === 409;
```

The matching inner `error.type` is `conflict_error`. The `message` can still go into the company's logs for a person to read, as long as no branch depends on its text.